**My understanding is that Claude Code can stop fetching feature flags while still sending telemetry. Is that right?**

That's right, starting with Claude Code 2.1.319. The release added the `CLAUDE_CODE_DISABLE_FEATURE_FLAGS` environment variable, which stops feature-flag fetching without turning off telemetry. Once fetching stops, every flag uses its built-in default.

Be aware of a related change in the same version: with feature flags off, auto mode asks about or denies calls the server can't check, with no fallback to the built-in classifier. Setting `CLAUDE_CODE_AUTO_MODE_SERVER=0` keeps the built-in classifier in use, and Bedrock, Vertex and Foundry were unchanged by that auto mode change.